**Python example of asking the Claude API for a compaction summary, please.**

This call requests a summary through server-side compaction, the beta feature that replaces an agent's older messages with a shorter summary written by Claude:

```python
summary = client.beta.messages.create(
    model="claude-opus-5-5",
    max_tokens=16000,
    betas=["compact-2026-09-04"],
    system=system,  # the same system prompt
    tools=tools,  # the same tools
    messages=history,  # the whole conversation
    compaction={"type": "summarize"},
)
```

Three variables come from your agent. `system` and `tools` must match what its other requests use, and `history` is the full conversation so far. The `betas` list carries the header that turns the feature on, and the `compaction` setting is what makes this a summary request. A summary is not guaranteed, so look at `stop_reason` on the result and use the block only when it is `"compaction"`.